`skills.get`, `sessions.get` and `sessions.update` are examples of IAM permissions that a self-hosted sandbox worker needs on top of `environments.processWork` before it can run a session on Claude Models on Google Cloud (Anthropic managed). With `skills.get` the worker downloads the skills of the agent. With `sessions.get` it reads the session together with the session's events. With `sessions.update` it sends tool results. These three illustrate the extra access and are not presented as a complete list.